`IList<T>` is the collection type of the Zoom Windows Meeting SDK, as described in the Zoom plugin's architecture guide in Anthropic's knowledge-work-plugins repository. Code iterates over it by reading the size with `GetCount()` and fetching each element with `GetItem(i)`. For example, `GetParticipantsList()` on the participants controller returns an `IList<unsigned int>*` holding user IDs.

```cpp
IList<unsigned int>* participantList = participantsCtrl->GetParticipantsList();
int count = participantList->GetCount();
for (int i = 0; i < count; i++) {
    unsigned int userId = participantList->GetItem(i);
    // Use userId...
}
```